**Q: If I check on Canva jobs every second, the designs should come back sooner. Why doesn't Anthropic's canva-creator skill do that?**

Faster polling doesn't help. The skill's Canva API reference, in the small-business plugin, sets a polling cadence of 3-5 seconds because checking more often burns quota without speeding up completion.

Quota is tight: the reference gives Canva's hard limit as 100 requests per minute per token. It estimates about 5 API calls per design: 1 `POST /autofills`, 1 `POST /exports` and about 3 polling rounds on `GET /autofills/{job_id}` and `GET /exports/{job_id}`. On that basis it treats about 15-20 designs per minute as a safe ceiling under the cap. Each extra status check is another request counted against the same 100.